**Field notes: comparing an MCP server's allowlist with its access log**

The server accepts tool calls from Anthropic and sits behind an IP allowlist. Its allowlist had these entries:

```text
160.79.104.0/21
153.61.208.0/20
34.162.46.92/32
34.162.102.82/32
34.162.136.91/32
34.162.142.92/32
34.162.183.95/32
```

**Entries.** The first two lines are Anthropic's fixed outbound ranges, which a restricted MCP server should allow, so they stayed. The five `/32` lines are outbound addresses that Anthropic no longer uses, and I deleted them.

**Sources in the log.** Accepted requests came from `160.79.104.0/21` and `153.61.216.0/21`. The latter is the part of `153.61.208.0/20` listed for connectors, along with Git hosts, webhooks, inference hooks, encryption key services, identity federation, OpenTelemetry trace deliveries and Claude Tag's connected services. The other part, `153.61.208.0/21`, is listed for file downloads. Any of these kinds can also arrive from `160.79.104.0/21`. The breakdown omits some kinds of traffic, and trace deliveries on Claude Platform on AWS use other, changeable addresses.

**Can the log say who called?** It can't from the address. The ranges are common to all Anthropic customers, so a match means only that Anthropic relayed the request. The allowlist therefore can't stand as the server's sole access control.

**A proposal I rejected.** The log records a JA4 TLS fingerprint per connection, and a teammate suggested matching on it. Anthropic's requests shouldn't be identified by JA3 or JA4, as any software update there may change the value.